**Q: I've gone through the endpoint, subscription, sound and log tools in the Vybit Notifications plugin for Claude. A colleague told me there are also some "peep" tools and even one with "time" in its name. True?**

Your colleague is right. The Claude marketplace listing for Vybit Notifications, the plugin that integrates Claude with the Vybit notification platform, includes five tools outside those groups:

```
peeps_list
peep_get
peep_create
meter_get
get_current_time
```

Three of them carry the peep name: `peeps_list` uses the plural, while `peep_get` and `peep_create` use the singular. The other two are `meter_get` and `get_current_time`. Counting these five, the listing shows 24 tools in all.